`vault_ids` is the field that attaches vaults to a Claude Managed Agents session. A vault stores credentials, including those that MCP servers need, and each credential is added with `client.beta.vaults.credentials.create`. The agent itself carries no MCP authentication; its `mcp_servers` entries only describe the server:

```
agent:    mcp_servers: [{type, name, url}]
session:  vault_ids: [...]
```

For OAuth credentials, Anthropic refreshes the token automatically, using the refresh token stored in the vault.